Before a small arbitration boutique adds anything new to Claude, its IT administrator, Tomasz, writes down exactly which functions each addition brings. A lawyer on the team has asked for the Jus Mundi service that appears in the Claude marketplace, and Tomasz needs its list of tools for his inventory.

His entry turns out to be short. Under the heading "Tools", the marketplace listing for Jus AI by Jus Mundi (Light Mode) names exactly one item:

```
legal_research
```

No second tool appears there. Tomasz records that this listing, which Jus Mundi labels "AI-powered global arbitration intelligence" and which offers its speed-oriented Light AI mode, provides a single tool called `legal_research`, spelled in lowercase with an underscore between the two words.